**A creation time that follows the document, not the group**

In the results of `GET /v1/organizations/claude_code/managed_settings/rbac_groups`, one timestamp may predate the time an RBAC Group received its Claude Code managed settings, and it may take a new value later. The reason is that it describes the settings document in use, marking when that document was first stored, so switching the group to another document alters it. This RFC 3339 field is `created_at`. It belongs to the Claude Code Managed Settings API, which is in beta for Claude Enterprise organizations only.